**A `!=` rule that matches too many requests**

When a Claude Tag bundle rule using `!=`, or some other negated test, begins matching all requests that carry a certain header or query parameter, check whether that name is being masked. Claude Code's self-hosted Agent Proxy hands Anthropic's check the placeholder `redacted-by-agent-proxy` for names listed in `SELF_HOSTED_AGENT_PROXY_REDACT_HEADERS` or `SELF_HOSTED_AGENT_PROXY_REDACT_QUERY_KEYS`, and the negated test then matches whenever the name is present. Presence checks, which ask only whether the header or parameter exists, are unaffected by this redaction.